Skills in Claude Code load into context in stages. Until a skill is needed, only its description, the text in `SKILL.md` that triggers it, is loaded. The procedure stays out of context until then. As a result, adding skills costs little, and a team can reasonably package every procedure it repeats as a skill of its own.